Running the GL Reconciler as a Claude Managed Agent involves four steps: file references are resolved, skills are uploaded, leaf-worker subagents are created, and the orchestrator is POSTed to `/v1/agents`. One script performs all of them once `ANTHROPIC_API_KEY` is exported:

```bash
export ANTHROPIC_API_KEY=sk-ant-...
scripts/deploy-managed-agent.sh gl-reconciler
```

Delegation to subagents, named `callable_agents`, is marked Research Preview, so the README points to each agent's own README for guidance on security and handoffs. The script belongs to Claude for Financial Services (`anthropics/financial-services`).